**Q: If the owner-liveness-sweep action finds a dead plugin repo in anthropics/claude-plugins-community, does it pull that entry from the marketplace automatically? I assumed that was its whole point.**

It doesn't. The `owner-liveness-sweep` action in the anthropics/claude-plugins-community GitHub repository is report-only. It runs a corpus-wide check of source availability and owner verification across the plugin marketplace's external github.com entries, and it sends what it finds to two places: the step summary and a findings JSON. The marketplace file is never edited by the sweep, and no entry is ever removed by it. A repository that has disappeared shows up as a finding, and the entry stays in the marketplace as far as the sweep is concerned.